The volunteer who codes for a community radio station sees "$4 / MTok" beside a Claude model and can't tell whether summarizing listener mail will cost pennies or hundreds. He expects about 3 million input tokens and 1 million output tokens a month.

MTok means million tokens, so $5 / MTok is $5 for every million tokens. Input and output have separate base prices:

| Model | Input / MTok | Output / MTok | His month |
| :-- | :-- | :-- | :-- |
| Claude Haiku 5.5 | From $0.10 | From $0.50 | From $0.80 |
| Claude Sonnet 5.6 | $2 | $10 | $16 |
| Claude Opus 5.6 | $4 | $20 | $32 |
| Claude Fable 5.2 | $8 | $40 | $64 |

The Claude Haiku 5.5 figures are starting prices, which makes its total a lower bound at base rates.